The follow-up task after linking a cloud account in Anthropic's Verification Portal depends on your reason for linking. If the reason is the Cyber Verification Program and the account is an AWS account or a Google Cloud project, turn on program access for the linked account. If the reason is sending user profile IDs, let your Anthropic account team know which accounts or projects you linked.